**Resources**, one of five Inspector tabs in the Console session viewer for Claude Managed Agents, shows five kinds of items for a session:

- mounted files
- repos
- memory stores, with per-session memory changes
- files in `/mnt/session/outputs`
- skills under `/workspace/skills`

The Inspector is the viewer's side panel, toggled with `d`. Only Developers and Admins can use the viewer.